**Q: I'm setting up a long eval-tuning loop for a Claude app, with a separate session that proposes the changes. What gets saved, and when?**

Write state after every round, not at the end. A new session should be able to read `_state.json` and the per-round `vN/` directories and resume exactly where an interrupted one stopped. Scores alone aren't enough for your setup. When the proposer/analyzer (the part that reads failures and suggests edits) runs as its own long-lived session, its working artifacts also belong under the flow directory, where the loop keeps its records. Those artifacts are the traces and scores it was handed and its rationale for each change. With them saved, an interrupted loop can reconstruct the proposer as well.